**Questions an accountant might ask about a tax-season-organizer estimate**

*Where does the math come from?*
It comes from calculation-assumptions.md, a reference file in the tax-season-organizer skill of Anthropic's Small Business plugin (GitHub repository anthropics/knowledge-work-plugins). The file documents the math and assumptions used for quarterly estimated tax calculations, with figures for the 2025 tax year.

*Will the assumptions be visible in the estimate?*
They are meant to be. The file instructs Claude to always surface them in the output so that the accountant can adjust them.

*Is there a sample calculation to check the method against?*
Yes, for self-employment (SE) tax. Starting from an illustrative net profit of USD 80,000, multiplying by 92.35% gives an SE tax base of USD 73,880. Multiplying that base by 15.3% gives SE tax of USD 11,304. Half of that amount, USD 5,652, is the deductible portion.

*Which federal income tax brackets does the file carry?*
It carries the 2025 brackets for a single filer. Taxable income of USD 0–11,925 is at 10%, and USD 11,926–48,475 is at 12%. The 22% rate covers USD 48,476–103,350, followed by 24% on USD 103,351–197,300. Above that, USD 197,301–250,525 is at 32%, USD 250,526–626,350 is at 35%, and income over USD 626,350 is at 37%. Before any of these numbers is used, it should be checked against the tax year the owner is actually asking about.

*Does the estimate replace professional review?*
No. The plugin states that it assists with small business workflows but does not provide financial, tax, legal or HR advice, and that outputs should be reviewed by the owner and, where appropriate, a qualified professional before use.